Anthropic's ticket routing guide for the Claude API describes how Claude can classify customer support tickets by intent, by urgency and by other criteria. It explains why Claude fits the task and then lays out the work itself. A developer writes a classification prompt, which is the set of instructions that tells Claude how to sort tickets, and deploys it. The developer then evaluates how well tickets are being routed and improves the routing.